If the `system` prompt sent to Claude Haiku 5.5 includes live state that differs on each request, the record in every later `thinking` block's `signature` stops matching, and the Claude API drops that reasoning or rejects the request. Dates and counters do the same, as does history that shifts while being converted through an SDK or internal message types. No feature depends on such edits and deleting them is a one-time repair, which is why preserved-thinking severity ranks them Tier 1, Accidental.